Claude Tag's Bundle change restrictions follow a fixed order in the Claude Tag API (beta, Claude Enterprise only), and the first one that describes an organization determines the response:

1. Restricted compliance configuration, such as zero data retention
2. Uses a customer-managed encryption key (CMEK)
3. Approved for CMEK, or such a key can't be ruled out
4. Stores data outside the US
5. Not enabled to run Claude's sessions in the cloud

The organization's Anthropic account team can say what it can change.